Picking the right token to decode matters when checking Claude API Workload Identity Federation for an AKS pod on the Entra-mediated path. The projected Kubernetes file is the wrong one, since Anthropic's federation rule does not see it. Expect `iss` to be `https://login.microsoftonline.com/<TENANT_ID>/v2.0`, `tid` to be the tenant ID, `aud` to be `<APP_ID>` (the audience app registration's client ID) and `ver` to be `2.0`, just as in a managed identity token. Those claims are found in the Entra-issued token from the `client_credentials` exchange, fetched from within a labeled pod.